**Q: When I hook Claude up to Microsoft 365, it only ever sees the text pulled out of my documents, right? I assumed it couldn't get the actual file.**

That has changed, though only in some apps. Anthropic's Claude changelog, in an entry titled "Request full Microsoft 365 files," announced that Claude can now ask the Microsoft 365 connector for the full file instead of only its extracted text. The condition matters: this applies in Claude apps that can save files. In those apps, Claude is no longer limited to the text taken out of a Microsoft 365 file and can request the whole file through the connector. The changelog lists the change under the Plugins feature of Claude.